Lena leads a four-person mobile team and needs Claude to build one prototype in the simulator. Before she relaxes anything, she wants to know whether the change stays inside that prototype or spreads to her other repositories and her colleagues.

It spreads in two ways. In Claude Code Desktop on macOS, strict sandbox mode combined with Bash sandboxing stops Claude's iOS Simulator tools (public beta) from building and running apps. Turning off the **Strict sandbox mode** toggle, found under **Settings > Code** or **Settings > Claude Code**, edits her user settings, and those apply across all of her projects. The second step is deleting `"allowUnsandboxedCommands": false` from the `sandbox` object in any settings file that still has it. If Lena makes that edit in `.claude/settings.json` and commits it, her teammates get the change too. Turning strict sandbox mode off also lets Claude retry shell commands outside the sandbox.